The **Delivery** column on the Claude Console's OpenTelemetry settings page shows the state of each destination, an OTLP endpoint that receives spans from the Claude API. The state can be up to a minute late.

| State | Meaning |
| --- | --- |
| **Healthy** | The last delivery succeeded. |
| **Failing** | The last delivery failed. |
| **No data** | The API hasn't tried a delivery yet. |
| **Disabled** | The destination doesn't receive spans. |

Hover over **Failing** for the error, or over **Disabled** for the reason.